**Who should be able to read the Terraform state for our Anthropic resources? I was going to grant every developer read-only access.**

Narrow that down to a single reader: the pipeline that applies the configuration. For the Anthropic Terraform provider (`anthropics/anthropic`), state should be readable only by that pipeline, so even read-only access for the wider team is too broad.

The state itself belongs in a remote backend with five properties: it's encrypted, versioned, access-logged and access-controlled, and it supports locking. S3 with a KMS key and least-privilege IAM is one example of such a setup. Never commit `.tfstate` files, and treat any state artifacts in CI as secrets too.